A connection ID and OAuth tokens are what a product's back end ends up holding once a customer has linked their Claude organization for Linked billing (Claude Platform OAuth, beta). The browser's part is to bring a one-time code back from the approval page. Turning that code into the ID and tokens is the back end's job: it sends the code to `auth.claude.com`, a step known as the code exchange.